**Do I pass my Anthropic API key when updating a workspace through Google Cloud?**

The Update Workspace example for Google Cloud (Anthropic managed) uses a Google credential instead. It keeps the `Authorization: Bearer` header, but the token is a Google application-default access token, printed by the command `gcloud auth application-default print-access-token`. The shell runs that command inline and inserts its output into the header:

```bash
curl https://claude.googleapis.com/v1/projects/$ANTHROPIC_GOOGLE_CLOUD_PROJECT/locations/global/claudeOrganization/invoke/v1/organizations/workspaces/$WORKSPACE_ID \
    -H 'Content-Type: application/json' \
    -H 'anthropic-version: 2026-10-21' \
    -H "Authorization: Bearer $(gcloud auth application-default print-access-token)" \
    -d '{"name": "Workspace Name"}'
```

By comparison, the `api.anthropic.com` example sends `Authorization: Bearer $ANTHROPIC_API_KEY` in that same header.